A graduate student running a weekend experiment sets up access to Claude that lasts only a day, and she asks a labmate whether anyone will remind her before it runs out. The labmate recalls getting a notice about his own credential, which had been set to last a month.

Their cases differ because of key lifetime. Anthropic emails the creator of a Claude Console API key as the key's expiration approaches. Keys with a lifetime shorter than 7 days are the exception: they expire without a warning email.

The student chose the 1 day preset, so she will get no warning and has to track the end date herself. The same holds for the 3 hours preset and for any custom duration under 7 days. Her labmate's key, made with the 30 days preset, qualified for the email, which went to him as its creator.